Aleph, a finance data plugin in the Claude Marketplace, says in its listing that it plugs Claude directly into a governed source of truth. The listing describes the data as clean, structured and cross-system, drawn from 200+ integrations. The system types it names are ERP (enterprise resource planning), CRM (customer relationship management), HRIS (human resources information system), spreadsheets and data warehouses, followed by "and more."